Claude in Excel is installed from Microsoft AppSource. Once it has been added, a keyboard shortcut opens it, and the keys depend on the operating system: Ctrl+Option+C on a Mac and Ctrl+Alt+C on Windows. The shortcut brings up the tool that lets a user talk with Claude about the spreadsheet from a sidebar.